After a legacy workspace key is swapped for a personal or service account key, Claude API requests may return a 400 `invalid_request_error` saying the key is not scoped to a workspace. The new key is scoped to the organization, and the deployment is missing the `anthropic-workspace-id` header. A full deployment changes the key where the integration reads it (typically `ANTHROPIC_API_KEY` or a secrets manager entry) and, for organization scope, adds the header. In the Python SDK, on one request:

```python
client = Anthropic()  # reads ANTHROPIC_API_KEY

message = client.messages.create(
    model="claude-opus-5-6",
    max_tokens=1024,
    messages=[{"role": "user", "content": "Hello, Claude"}],
    extra_headers={"anthropic-workspace-id": "wrkspc_01AbCdEfGhJkLmNpQrStUvWx"},
)
```